Claude Managed Agents is Anthropic's suite of composable APIs for building and deploying production-grade agents. It pairs two things: an agent harness tuned for performance and production infrastructure. The harness is the machinery around the model, including the loop that asks Claude what to do, runs tools and feeds results back. According to Anthropic, this pairing allows teams to go from prototype to launch in days rather than months.